A chief operating officer at a retailer hears three requests in one week: analysts want to study huge sales datasets, department heads want repetitive processes automated, and office staff want help with slides and spreadsheets. The Powered by Claude directory, claude.com's curated list of businesses that use Claude, has a listing that fits each request. Databricks provides a unified analytics platform for big data and machine learning, for processing and analyzing large datasets. Dust is building AI assistants for work that automate workflows and provide insights across various business functions. Genspark is an all-in-one AI workspace with AI Slides, AI Sheets, AI Docs and other tools. Genspark claims any office work can now be done with a simple prompt, and its stated vision is the 3-day workweek.